To check a refactor, a developer of an interactive-fiction editor resubmits stored multi-turn transcripts to Claude Fable 5.2 as one bulk job. Every item succeeds, and he concludes that his new code leaves earlier turns untouched.

That conclusion is unsafe. The job went through the Message Batches API, which treats preserved thinking (the check that each `thinking` block matches the conversation before it) leniently by default. While the check's behavior field, the one that accepts `drop_block` or `error`, is unset, a batch item never fails on this check. The API drops the failing blocks or, on some models, can let them through, and it sends no diagnosis header. Edited histories can therefore come back looking like clean successes.

If he wants an item with an edited history to fail, he must set that field to `"error"` explicitly on the batch requests.